Pinned messages are one of the things the discover-brand skill checks in Slack. The skill, part of Tribe AI's Brand Voice plugin for Claude Cowork, directs this check at two channels in particular, #brand and #marketing. The stated reason is that pinned items often contain approved brand resources or decisions. This step sits alongside channel search and message search in the plugin's Slack strategy.